A company's operations director has started letting AI agents act on employees' behalf, and she asks whether defenses that improve themselves will stay limited to the inbox. At Doppel, the plan is broader than email. Anthropic's case study says Doppel is building the same self-healing approach into the rest of its products as it expands its platform to protect agents and people. Self-healing refers to the system Doppel built for email threat detection, where Claude helps identify the pattern behind an attack and suggests changes that help catch similar threats later. The wider scope follows the threat: Doppel describes social engineering attacks as aimed at people and, increasingly, the AI agents acting for them. The case study describes the expansion as work in progress.